**Lecture notes: why cited extraction on the Claude API returns text blocks, not a JSON object**

Structured outputs hold a reply to a strict JSON schema. Citations work by interleaving citation blocks with text so that each claim sits next to its evidence. The two demands conflict, so the Messages API does not allow them together. Other features raise no such conflict: prompt caching, token counting and batch processing all work with citations.

Structure can still be obtained by asking for it in words. Take a citations-enabled plain text document containing "The grass is green. The sky is blue." and send this prompt with it to `claude-opus-5-6`:

```text
Extract these fields from the document: grass_color, sky_color.
Answer with one line per field in the form "field: value", and cite the document for each line. After the colon, write only the value, with no explanation or quotation.
```

A response can look like this, with citation objects abbreviated:

```text
{"type": "text", "text": "grass_color: "}
{"type": "text", "text": "green", "citations": [...]}
{"type": "text", "text": "\nsky_color: "}
{"type": "text", "text": "blue", "citations": [...]}
```

Four blocks encode two lines, so block boundaries and line boundaries are different things. Here uncited labels alternate with cited values, but a cited block may equally contain an entire line such as `sky_color: blue`. A parser has to accept both.

The remedy is to rebuild lines first. Walk the `text` blocks in order and append each one's text to the line under construction. Whenever a newline character appears, begin a new line. Hand a block's `citations` to every line that contains part of its text. In the example, the third block's leading newline closes `grass_color: green`, which keeps the second block's citations, and `sky_color: blue` inherits those of the fourth.